Big refactors keep slipping through on a single approval at Nadia's game studio, so she added a rule for large pull requests. She then realized that nothing in her file spoke for the small ones. In a Claude Approvals policy file, `.claude/approvals.yml`, a rule with an `if` key applies only while its condition is true.

The fix is a second rule for the same files, with a `verdict` key (what Claude does and who has to approve) and no `if` key. That rule still applies when the condition is false.

```yaml
# under rules
  - purpose: "A large change takes two people."
    paths: ["src/**"]
    if: "pr/files_changed > 50"
    verdict: { claude: comments, seats: 2 }
  - purpose: "Every change takes one person."
    paths: ["src/**"]
    verdict: { claude: comments, seats: 1 }
```

A pull request that changes more than 50 files now takes two people, since Approvals takes the strictest of the verdicts that apply. A smaller one takes one.